A wedding planner wants Claude to build a browsable gallery of venue ideas but stalls at the empty message box, unsure what a good request contains. The example prompt in Claude Academy's bucket list use case gives him a pattern to borrow, because it covers four things.

It states a concept: browsing life experiences as if in a high-end boutique. It sets a design standard: a world-class iOS app whose typography, spacing and hierarchy feel curated. It lists required features: experiences by category, saving to "My List", toggling between browsing and saved items, and satisfying interactions when selecting something. It also names the content, asking Claude to populate the app with beautiful life experiences.

He can fill in the same four parts for venues and send them as one message.